The `customize` skill of the law-student plugin, in Anthropic's claude-for-legal repository, uses adding a new class as an example of how a profile change affects other skills. Its sample explanation reads: "`/outline-builder` will scaffold a new outline for this class. `/flashcards` will add a new subject bucket. `/cold-call-prep` will ask for a seat and a topic when you invoke it for this class."